Some applications need Claude to stop returning several tool calls in one response. Because parallel tool use is enabled by default in the Claude API, they must switch it off explicitly. The switch lives within the request's `tool_choice` object, not at the top level beside `model` and `messages`, and the `tool_choice` type determines its exact effect. The field to add there is `disable_parallel_tool_use: true`.